**Q: I bumped effort to `max` on Claude Sonnet 5.5 for a hard task and a request that ran fine yesterday now gives a 400. Thinking is set to `between_tools`. Related?**

Yes, that combination is the cause. `thinking: {type: "between_tools"}`, the setting that turns thinking off on Claude Sonnet 5.5, is valid only at effort `high` or below. At `xhigh` or `max`, the Claude API returns a 400.

You have two ways out. Lower the effort to `high` or below and keep `between_tools`, or keep `max` and omit the `thinking` parameter. The setting is also exclusive to Claude Sonnet 5.5: any other model returns a 400 for it, and the fix on those models is likewise to omit `thinking`.